The Admin Activity log type in Cloud Audit Logs is always on, while its counterpart, Data Access, stays off until someone enables it. Every API route of Claude Models on Google Cloud (Anthropic managed), Anthropic's Claude API reached through a Google Cloud project, belongs to one of these two types. Admin Activity takes the encryption key routes, together with some other organization-level routes that the IAM permissions page doesn't list. Data Access covers most routes.